A printable PDF study guide and a set of Anki-compatible flashcards for import can be generated from the data in an anatomy explorer that Claude built, using the same terminology as the app. Self-testing is available too, through a quiz mode that records accuracy, and so is finer anatomical detail where you want more granularity. Each addition comes from continuing the conversation with Claude and sending a follow-up prompt once the first build is done.